**Getting past installation before the workshop starts**

An IT support lead at a company with restrictions on package installs feared that half a training session would be lost to setup errors. PwC dealt with this before its Claude Code training, according to partner Ussama Baggili in Anthropic's customer Q&A. He noted that installing Claude Code can be complex where package installations are restricted. PwC reduced the setup to a single-line script that people ran to get everything installed. It also handled the security hurdles ahead of time. Baggili's reasoning was that if the install goes wrong or people stumble on their prompting, they may not feel the benefit of Claude Code. He wanted them able to do more with it immediately: "Not tomorrow, not next week."